**Activity trends in Claude Code usage analytics**

Activity trends is an organization-level metric in Claude Code usage analytics that gives a daily view of active users and sessions over time. Tracking it helps an organization understand when its team uses Claude Code most effectively and ensure adequate seat allocation during peak periods. On Team and Enterprise plans it appears on the Usage tab, where data refreshes daily. Access goes to Team Owners and Primary Owners, Enterprise Owners, Primary Owners and Admins with a qualifying seat, and Claude Console users in Admin, Billing or Developer roles.